**Shortening history without losing Claude's earlier reasoning**

Thinking blocks hold the reasoning that Claude does before it answers. Under preserved thinking, a block from an earlier turn is used only when two things are true: the current model is able to read it, and everything ahead of it is unchanged. "Everything" covers the system prompt, the tools and the earlier messages. A related but distinct feature, interleaved thinking, has Claude reason about each tool result between calls, before taking its next action.

That second condition matters because Claude Platform offers several ways to reduce a growing history. Context editing, in the Messages API, removes selected material, with old tool results and old thinking blocks as typical targets. Compaction summarizes. In threshold compaction the API acts automatically, condensing older context inside the request when the conversation reaches a token threshold. In on-demand compaction, a Messages API feature, nothing happens until the application asks, and then Claude writes a summary that takes the place of the earlier messages.

On-demand compaction has variants for two concerns. When the exact wording of recent exchanges matters, keep-tail compaction summarizes only the older turns and leaves the last few verbatim after the summary. When the conversation should not pause, background compaction runs the request while work proceeds on the full history, and the summary is swapped in on arrival.

Replacing earlier messages is a change to what precedes the kept turns, yet their thinking is not necessarily lost. On models with preserved thinking, thinking blocks in turns retained after on-demand compaction can stay valid. This holds only under the conditions stated for that feature, so an application should check them before relying on it.